Earnings, a product launch or a regulatory decision can each confirm an investment thesis or break it, and events of that kind still to come are called catalysts. To keep them in view, a catalyst calendar lists each one under four columns: Date, Event, Expected Impact and Notes. Both the definition and the calendar come from thesis-tracker, Anthropic's equity-research skill in the anthropics/financial-services GitHub repository.